The crm-autopilot skill in Anthropic's small-business plugin resolves the deal in its log-email example with two lookups. First it looks up the external contact's email address in HubSpot, and then it finds the open deals associated to that contact. In the made-up scenario, `sarah.lin@acme.com` returns an existing contact, Sarah Lin of Acme Corp, who has exactly one open deal, "Acme Q2 Expansion". Because only one open deal is associated, the match is unambiguous and no fuzzy match is needed.